Every morning Hana spends her first half hour telling her AI coding tool how her farm-inventory app is organized, and the changes it makes look less and less like what she first imagined.

Anthropic's Founder's Playbook for AI-native startups describes this as a predictable wall. Founders who skip specs, architectural decisions and context files such as CLAUDE.md, the project-level instruction file for Claude Code, find that every new session requires re-explaining the codebase and that AI-generated changes drift from the original vision.

For that reason the playbook adds two goals to the minimum viable product (MVP) stage, alongside shipping something users will use. One is moving fast without accruing the kind of technical debt that compounds. The other is investing in persistent context from day one, because the founder collaborates with AI on the codebase session after session. Hana's fix is to write those specs, decisions and context files down.